A push credential scoped to exactly one intended push limits what a session could do with it. That scope matters on Claude Code self-hosted runners, in public beta on Team and Enterprise plans, because sessions can write git configuration files, and a credential helper or filter driver named in them runs with the privileges of the script that invoked git. Those files can also redirect a push. For these reasons, assume a session can get hold of whatever credential a lifecycle hook, such as `post-session`, hands to git.